A separate name and a separate directory keep the new install apart from the old one when a Claude Enterprise team replaces an MCP tunnel showing "This is a beta tunnel". The old install stays in place under its own name, `mcp-tunnel` by default. Beside it, the team runs either the Helm or the Docker Compose setup through the test tool call, and in every step and command for that new install, and no other, it writes `mcp-tunnel-3` where `mcp-tunnel` appears.